**Q: A client hung up halfway through a streamed tool call on my MCP server. Should I keep working in case it comes back, or wait for a cancel message?**

Neither. Under revision 2026-07-28 of the Model Context Protocol (MCP) Streamable HTTP transport, your server MUST treat the closing of a request's Server-Sent Events (SSE) response stream as cancellation of that request. Each request has a response stream of its own, so the disconnect points to exactly one request.

Once the stream closes, you SHOULD stop work on that request as soon as practical, and you MUST NOT send any further messages for it. No `notifications/cancelled` message is expected, since that notification is used only on the stdio transport. Resuming streams through `Last-Event-ID` is not supported.